After an acquisition, a hotel guest-messaging product ended up with its homepage on the new parent's domain while sign-in callbacks still arrive on the old brand's domain. Hotels will connect their organizations and pay for their own Claude usage, and an engineer has started planning a proxy just to move the callbacks under the homepage's domain.

The proxy is unnecessary here. Linked billing (Claude Platform OAuth, beta) has a publishing rule for redirect URIs, the addresses customers return to, that ties them to the homepage's domain, with exceptions such as `localhost` and domains the organization has already proven. That rule doesn't apply when the owning organization has invoiced billing, meaning Anthropic invoices it for API usage and it buys no prepaid credits. This company is invoiced, so it can publish with the redirect URI on the old domain once client authentication is set up.